# Short-answer practice: the request that creates a `wag` credential

These questions cover self-hosted Claude Managed Agents, where a `wag` vault credential makes the server fetch an OAuth token for an agent through a workload authorization grant (beta). They refer to this request:

```bash
curl -sS --fail-with-body "$ANTHROPIC_BASE_URL/v1/vaults/vlt_011CZkZDLs7fYzm3hXhGLUvx/credentials" \
  -H "x-api-key: $ANTHROPIC_API_KEY" \
  -H "anthropic-version: 2026-10-21" \
  -H "anthropic-beta: managed-agents-2026-04-01,self-hosted-2026-12-01" \
  -H "content-type: application/json" \
  -d '{"display_name": "Tickets", "auth": {"type": "wag", "mcp_server_url": "https://mcp.example.com/tickets", "scope": "tickets:read"}}'
```

**1. Which header changes under single sign-on?**
`x-api-key` gives way to `Authorization: Bearer <token>`.

**2. How are several scopes written?**
They go in the one `scope` value, separated by spaces.

**3. What happens when `scope` is left out?**
The authorization server's rules determine the access. Keycloak users don't have this option and always set `scope`.

**4. Must the other requests that give an agent access carry `self-hosted-2026-12-01`?**
No. Only the credential-creation request needs that beta.

**5. A colleague translates the call to `ant beta:vaults:credentials create` and passes `--beta self-hosted-2026-12-01`. What is wrong?**
The `--beta` flag replaces the default beta instead of adding to it. The value has to be `managed-agents-2026-04-01,self-hosted-2026-12-01`.

**6. The same colleague feeds `auth` through standard input. Why object?**
Some `ant` releases drop `scope` from standard input and report no error, which leaves a credential without the scope that was intended. The `--auth` flag avoids this:

```bash
ant beta:vaults:credentials create \
  --vault-id vlt_011CZkZDLs7fYzm3hXhGLUvx \
  --display-name Tickets \
  --beta managed-agents-2026-04-01,self-hosted-2026-12-01 \
  --auth '{type: wag, mcp_server_url: "https://mcp.example.com/tickets", scope: "tickets:read"}'
```